`vimInsertModeRemaps` is a Claude Code setting for people who use vim editor mode. It maps a sequence of two keys typed in INSERT mode to Escape. Nothing is remapped by default, because the key is unset. The setting does something only when `editorMode` is `"vim"`, and it belongs in user or managed settings. This entry makes typing `jj` act as Escape:

```json
{
  "vimInsertModeRemaps": {
    "jj": "<Esc>"
  }
}
```